A contractor hired by a water utility is ready to test a tool that reads and adjusts employees' Claude caps, but has no credential and isn't sure whom to ask or what to ask for.

The utility is on Claude Enterprise, so the tool uses the Spend Limits API, and that API requires an Enterprise Admin API key. The person to ask is the organization's primary owner, who creates the key in claude.ai and selects its scopes. The contractor's message should name the scopes needed:

- `read:spend_limits` for `GET` endpoints, such as listing members' effective limits or their requests for a higher limit.
- `write:spend_limits` for `POST` and `DELETE` endpoints, such as setting or clearing a per-user override and approving or denying a request.

Since this tool both reads and changes limits, it needs both scopes.